**Turning Claude's dependency view into an artifact**

On request, Claude can convert the syllabus dependency view, the graph of which course topics rely on which, into an artifact intended for sharing with students. The map that served the teacher for planning then serves the class as a study map. One condition applies: whether the artifact can be shared, and in what way, depends on the user's Claude plan.